**Why won't our self-hosted Claude Managed Agents server accept `environment_variable` vault credentials? I assumed every credential type worked out of the box.**

That type depends on the egress gateway, which is off by default. `egress.gateway_enabled` (environment variable `CMA_EGRESS__GATEWAY_ENABLED`, default `false`) decides whether the server works with the gateway and whether it accepts `environment_variable` vault credentials. Set it to `true` and set up the gateway.

The switch also gates every other `egress.*` setting. If any of them, such as `egress.gateway_listen` or `egress.swap_header_names`, is set while `egress.gateway_enabled` isn't `true`, the server doesn't start. When you disable the gateway later, remove those other settings in the same edit.